**Quality Checklist: entities, terminology and filters**

Three items on the data-context-extractor skill's Quality Checklist deal with a generated skill's business content. Before delivery, Claude is to verify that the entity disambiguation section is clear, that key terminology is defined, and that standard filters/exclusions are documented. Entity disambiguation means settling what people at the company mean by words like "user" or "customer". The skill is part of the data plugin in Anthropic's anthropics/knowledge-work-plugins repository and generates company-specific data analysis skills.